On his company laptop, an analyst installing tau2-bench, Sierra's agentic tool-use benchmark, sees `Because there are no versions of <package>` for a package he can plainly find on public PyPI.

The τ-bench setup guide for Anthropic's "Picking the Right Model" workshop reads this as a private PyPI mirror blocking an unapproved package, which happens when the environment proxies PyPI, as is common in corporate setups. The fastest path depends on where the package sits. If it belongs to an unused extra (an optional dependency group), he can delete that whole extra block from `pyproject.toml` and also remove it from the `all = [...]` meta-extra. The `voice` extra is the usual culprit, with packages such as `aws-sdk-bedrock-runtime` and `livekit-agents`.

After the edit, he deletes the stale `uv.lock` before running `uv sync` again and does not commit the change.